**Q: Did the MCP Events Extension invent its own webhook signature format? I'd rather not write a verifier from scratch.**

You shouldn't have to. SEP-3415, the MCP Events Extension proposal (created 2026-10-05, status Final), adopts Standard Webhooks as a profile for webhook delivery. That covers the `webhook-id`, `webhook-timestamp` and `webhook-signature` headers, HMAC signatures prefixed `v1,`, secrets prefixed `whsec_`, and multi-signature rotation.

Because the format already exists, off-the-shelf verifier libraries are available in most languages. It also brings a defined asymmetric signing path, prefixed `v1a,`.

The cost is a dependency on an external community specification. The proposal accepts this because Standard Webhooks is small, stable and pinnable, and the choice is not a one-way door. SEP-3415 records the design as accepted, so check the current MCP specification for later changes.